**Which Azure role does Anthropic need on my key for Claude CMEK, and at what scope?**

For a customer-managed encryption key (CMEK) in Azure Key Vault, assign **Key Vault Crypto Service Encryption User** to Anthropic's service principal, `anthropic-cmek-client-us`. Scope the assignment to the individual key rather than the whole vault. With the Azure CLI, look up the vault's resource ID and append the key path:

```bash
VAULT_ID=$(az keyvault show --name <your-vault-name> --query id -o tsv)

az role assignment create \
  --role "Key Vault Crypto Service Encryption User" \
  --assignee-object-id <sp-object-id> \
  --assignee-principal-type ServicePrincipal \
  --scope "${VAULT_ID}/keys/<your-key-name>"
```

Here `<sp-object-id>` is the `id` of Anthropic's service principal in your Entra tenant. The role lets Anthropic's application read the key's metadata and use the key to wrap and unwrap other keys.